`OrderService` and `RiskService` are the two illustrative microservices in Anthropic's Code Modernization Playbook, and they communicate through asynchronous events. `OrderService` is a REST controller whose `createOrder` method carries `@CircuitBreaker(name = "order-creation")`. It builds an order with status `PENDING_RISK_CHECK`, saves it, publishes an `OrderCreatedEvent` and returns an accepted response:

```java
      .status(OrderStatus.PENDING_RISK_CHECK)
      .build();

    order = orderRepository.save(order);

    // Asynchronous event-driven communication
    eventPublisher.publish(new OrderCreatedEvent(order));

    return ResponseEntity.accepted().body(OrderResponse.from(order));
```

`RiskService`, which has its own data store, handles that event using `@EventListener` and `@Async`, then publishes either a `RiskApprovedEvent` or a `RiskRejectedEvent`.